A mounted memory store in Claude Managed Agents (public beta) shows up in the session's container as a filesystem directory. The store is a persistent collection of small text documents, and attaching it through the session's `resources[]` is what triggers the mount. From there the agent reads and writes those documents using the same file tools it applies to any other file. The agent is told about the directory by a note in the system prompt saying that the mount is there.